Claude Tag, written @Claude, is Anthropic's product for bringing Claude into Slack by tagging it. Once tagged, Claude reads threads, understands the full context of the conversation and reacts in real time, which Anthropic presents as a way for a team to move forward together. Claude Tag is available for Claude Enterprise and Team customers in Slack.